Greyed-out UI, disabled buttons, and no further calls that change model context or inject messages: this is how an older MCP App widget copy behaves once it detects a newer copy in the same Claude conversation. The detection happens on a shared `BroadcastChannel`, where instances announce their server-issued keys. The older copy applies these restrictions to itself, and in the supersession pattern it is then described as superseded.